**Total beginner question: what *is* an Agent Skill at runtime? A plugin? A hosted function?**

It's a directory. Agent Skills exist as folders on a virtual machine inside a code execution environment, where Claude has filesystem access, bash commands and the ability to execute code.

Claude works with those folders using the same bash commands you would type to navigate files on your own computer. To load a PDF Skill's instructions, for example, it can run:

```bash
cat /mnt/skills/pdf/SKILL.md
```

It reads further files with more bash commands and runs bundled scripts through bash too. With the Messages API, this is why a request lists Skills in `container.skills` and also includes the code execution tool: the Skills run in that tool's container.